**The `Too short` hint in Claude Code agent view**

`Too short` is the hint that the dispatch input in Claude Code agent view (research preview) shows when it rejects a prompt with fewer than four characters. The limit keeps a stray keystroke from starting a session. The input expects a task description, not a conversational opener, so describe what the session should do, such as `investigate the flaky checkout test`.